**Q: My understanding is that Opus Growth looks at conversion tracking across several tools at once, not one by one. Is that right?**

Yes. According to the Claude marketplace listing for the Opus Growth plugin, it checks conversion tracking across four systems together: Google Ads, Meta Ads, GA4 (Google Analytics 4) and Google Tag Manager. Conversion tracking is the setup that records when a visitor completes an action such as a purchase. The listing gives the purpose of this combined check in its heading, "Catches uncounted sales", meaning sales that took place but were never recorded by the tracking.